Video On-Demand Registrations is a group of four Zoom Events endpoints in the granular OAuth scopes reference of the Zoom plugin, part of Anthropic's knowledge-work-plugins repository. List VOD Registration is mapped to `zoom_events:read:vod_registrations`, and VOD channel registration to `zoom_events:write:vod_registration`. For the questions, Get VOD Registration Questions is mapped to `zoom_events:read:vod_registration_questions`, and the endpoint that updates VOD channel registration questions to `zoom_events:update:vod_registration_questions`. Each scope is also listed with an `:admin` suffix.